From a solo developer building a support bot in Go: "Claude can email customers through my tool, and I want a yes from me before anything goes out. I use the SDK's tool runner. Which part of my code should hold that yes-or-no check?"

Put it in the handler, the function you pass when you create the tool. The Go SDK's tool runner (beta) always runs the tools Claude calls, so the handler is where a call can be denied. The approval gate has to come ahead of the line that sends the email:

```go
if !approved(input.To) {
    return anthropic.BetaToolResultBlockParamContentUnion{}, fmt.Errorf("denied by the user: %s", input.To)
}
if err := sendEmail(input.To); err != nil {
    return anthropic.BetaToolResultBlockParamContentUnion{}, err
}
```

`approved` and `sendEmail` are your own functions. Handlers for one turn run concurrently, so `approved` must be safe to call in parallel.